A parking-permit service started as a Python prototype, and its production code is split across a PHP website, a Java back end and a Go worker. The developer porting the session-creation code pastes the Python field name everywhere and gets nowhere.

The field in question selects the sandbox for a session in Claude Managed Agents on Amazon Bedrock (beta), and each SDK spells it in its own style:

| SDK language | Field name |
| --- | --- |
| Python | `environment_id` |
| Java | `environmentId` |
| PHP | `environmentID` |
| C# and Go | `EnvironmentID` |

Java and PHP differ only in the last letter's case. Whatever the spelling, the value is an Amazon Resource Name (ARN): an AgentCore Runtime or one of its endpoints for tools in the AWS account, or the project's self-hosted environment ARN for tools on your own machine.